**I'm tired of flipping between Tools and Protocol in the MCP Inspector. Can I watch traffic while I call tools?**

Pin the monitor group. In the MCP Inspector web client, Tasks, Logs, Protocol, Network and Console form that group; once pinned, they leave the tab bar and move to a monitoring sidebar on the right, visible while you work in Tools or Resources. Drag its edge to set a width between 480 and 720 pixels. On narrower windows the maximum shrinks so the main area keeps at least 768 pixels. The width and the selected monitor tab survive reloads. In the sidebar, each panel keeps a compact filter in its header, and sort, **Refresh**, **Clear** and **Export** move into a **More actions** menu.